**Q: People keep warning me about "bad chunking" in RAG. What does the failure actually look like in practice?**

Picture a RAG (Retrieval Augmented Generation) pipeline built on the Claude API, where documents are split into chunks and a chunk is inserted into the prompt next to the user's question. One document has a section on medical research and another section on software engineering. A user asks, "How many bugs did engineers fix this year?" If the document was chunked poorly, the prompt might receive the medical research text instead of the engineering text. The cause is simple: the medical section happens to use the word "bug" in a different context, calling XDR-47 a "bug" not seen before. The question was about software, but the inserted context is about medicine.